`CMA_STORE__CREDENTIALS_ENCRYPTION_KEY` is the key with which the self-hosted Claude Managed Agents server encrypts the credentials that it stores. A restored database needs this key, so save a copy somewhere outside the Kubernetes cluster. During install the value sits in the shell variable `ENCRYPTION_KEY`, and `echo "$ENCRYPTION_KEY"` prints it. The temporary file `secrets.env`, which holds the database password and Claude API key under `chmod 600`, should be deleted after the Secrets are created. The database password remains in the Secret `cma-server-db`.